**The General tab switch on the Claude Tag Slack page**

The switch at the top of the **General** tab, on the **Slack** page of Claude Tag settings in claude.ai, is the one an Owner turns off when limiting Claude to approved Slack channels. Approved channels are then turned on individually through the Claude Tag API, a beta for Claude Enterprise organizations. A second switch sits at the top of Claude Tag settings, and it works differently: it turns Claude off in approved channels too.